**List Skills endpoint in the Claude API**

List Skills is the Claude API endpoint at `GET /v1/skills`. It belongs to the beta part of the Claude API reference. A call returns skills as a paginated list, meaning the results arrive one page at a time: the response carries an array of skills together with a token for fetching the following page. On the Claude API itself, the full URL is `https://api.anthropic.com/v1/skills`.